**Q: C++/CLI wrapper around the Zoom Video SDK: how should cleanup and buffer conversion work?**

Two patterns from the `video-sdk/windows` skill in the partner-built Zoom plugin for Claude address these. For cleanup, the wrapper class defines both a destructor, `~Class()`, and a finalizer, `!Class()`, and the pair provides IDisposable cleanup. For converting arrays and buffers, the skill pairs `pin_ptr` with `Marshal::Copy`. It presents these as general C++/CLI patterns for wrapping any native library for .NET, including the Zoom Video SDK for Windows. The destructor-plus-finalizer pattern appears as Pattern 4 in the skill's `examples/dotnet-winforms/README.md`.